Someone who cannot get into their Claude account should turn off any VPN, switch off active browser extensions, and clear the cache and cookies in the browser. When the problem continues after all three, the next move is to look for active incidents on the Claude status page. This sequence is the troubleshooting for generic login errors, such as the message "There was an error logging you in."